Priya runs the technical side of a small translation agency and opens her API account every few weeks. She remembers scrolling down one long list of pages on the left side of the screen, and today that list is gone. She wonders whether something broke.

Nothing broke. Anthropic's changelog entry "Claude Console gets new navigation" announced a change to the Claude Console, which serves API accounts. The sidebar no longer shows one long scrolling list. It groups pages into sections, such as Messages and Agents. To reach a page now, Priya picks the sidebar section it belongs to. Messages and Agents are the two sections that the entry names as examples.